Each new hire at a growing consultancy messages the operations lead with the same question: how do I link my notes app, project tracker and file storage to Claude? Walking people through each tool takes up her mornings. Claude auto-connect is Anthropic's answer, and it was announced as being in beta on eligible Team and Enterprise plans. With it, connecting an app like Notion, Atlassian or Dropbox becomes a one-time setup. After that, employees are connected to the tool the first time they use it in Claude, instead of connecting each one individually. Before counting on it, the operations lead needs to confirm that her firm's plan is an eligible one. Claude still works within each employee's existing permissions, whichever way a tool is connected.